**My POST to the Claude Desktop config endpoint came back 400. Did some of my changes get saved anyway?**

No. A `400` from the Admin API endpoint `https://api.anthropic.com/v1/organizations/desktop_config` means the server refused the JSON document you submitted, and nothing from that request is stored. The Enterprise Admin Console configuration for your Claude Desktop deployment stays as it was before the call, so there is no partial write to roll back. Read the error message, correct the document, and send the whole thing again. One known trigger is leaving the read-only fields `version`, `checksum`, or `updated_at` in the body, because a write accepts only `config`, `status`, `group_settings`, and `expected_version`.